**`rescue` in Ruby and `catch` in PHP: three-step Claude API chains**

`rescue` clauses in the Anthropic Ruby SDK go from `NotFoundError` (404) to `RateLimitError` (429) to the base class `APIStatusError`, each written under `Anthropic::Errors`. `catch` clauses in the Anthropic PHP SDK mirror them with `NotFoundException`, `RateLimitException` and `APIStatusException`, which belong to the `Anthropic\Core\Exceptions` namespace.

```ruby
begin
  # Claude API call
rescue Anthropic::Errors::NotFoundError
rescue Anthropic::Errors::RateLimitError
rescue Anthropic::Errors::APIStatusError
end
```

```php
try { /* Claude API call */ }
catch (NotFoundException $e) { }
catch (RateLimitException $e) { }
catch (APIStatusException $e) { }
```